# How to Smoke-Test chartkit

chartkit is the plotting kit that ships with the graphing skill in the claude-tag-data-viz plugin. The skill's verification step is a minimal render that Claude runs and then inspects.

**1. Run the test.** Replace `/path/to/graphing/scripts` with the real absolute path of the skill's `scripts/` directory.

```bash
python3 -c "
import sys
sys.path.insert(0, '/path/to/graphing/scripts')
import chartkit as ck
import matplotlib.pyplot as plt
c = ck.theme()
fig, ax = plt.subplots(figsize=(8, 4))
ax.bar(['A', 'B', 'C'], [10, 30, 20], color=c.accent, width=0.5)
ck.finish(ax, title='chartkit smoke test')
print(ck.save(fig, '/tmp/ck_smoke'))
"
```

The command puts the scripts directory on `sys.path`, imports the kit as `ck`, applies the default theme, draws three sample bars in the accent color, frames the chart and saves it under the stem `/tmp/ck_smoke`.

**2. Check the output.** Confirm that a non-empty PNG was written. Then read the image back and check that it renders correctly.

**3. Change the data handling for real charts.** The test types fixed sample labels and numbers directly into a shell command. Retrieved labels and values must be treated differently: the skill tells Claude to load them from a file and never to retype them into a shell command, because the shell can run them.

**4. Complete the frame for real charts.** The test passes only a title to `finish`. A chart meant for a reader normally carries three pieces of text. The title states what the chart shows, the subtitle gives the time range or scope, and the source caption records where the data came from and when. The skill allows any of these to be dropped, provided the omission is deliberate.